**I assumed Calendly in Claude only deals with upcoming bookings and has nothing for meetings that already happened. Is that right?**

No, that is mistaken. According to its Claude marketplace listing, Calendly in Claude also lets you find and summarize meeting recaps, revisit key decisions and action items, and access transcripts. The listing says that all of this happens "without leaving Claude." Recaps are even part of its one-line description, "Manage scheduling and access meeting recaps." These abilities sit alongside the forward-looking ones on the listing, such as booking meetings, sharing scheduling links and adjusting availability.